With a personal or service account key scoped to the organization, a user of the Claude Platform `ant` CLI has to say which workspace a command should run in. The workspace is given by its ID, which has the form `wrkspc_...`. It can be passed with the `--workspace-id` flag, or set in an environment variable that `ant` picks up on its own, `ANTHROPIC_WORKSPACE_ID`:

```bash
export ANTHROPIC_WORKSPACE_ID=wrkspc_01...
ant messages create \
  --model claude-opus-5-6 \
  --max-tokens 1024 \
  --message '{role: user, content: "Hello, Claude"}'
```